**A custom role assigned to a SCIM group has no effect**

An admin assigns a custom role to a SCIM-synced group in Claude Enterprise, yet the members' access doesn't change. This happens when the identity provider group is mapped to a different role, such as User, in the group-to-role mapping, so members draw permissions from that assigned role instead. Custom role permissions reach only people whose role in Organization settings > Members reads "Custom," and the fix is to point the group's mapping at "Custom."